**Q: I'm in-house counsel and just found Anthropic's claude-for-legal repo on GitHub. Is there something in it that gets me up to speed on a single lawsuit before I talk to my GC?**

The `matter-briefing` skill does that job. It belongs to the litigation-legal plugin, also called the Litigation Counsel plugin, in the claude-for-legal repository. It produces a deep briefing on one litigation matter, meant to be ready before an update to the general counsel (GC) or a call with outside counsel. The briefing covers five things: the matter's current posture, what has changed, the next deadline, open questions, and a risk re-assessment check that asks whether the recorded risk rating still reflects reality. Like every output of the plugin, the briefing is a draft for attorney review, not a legal conclusion.